Users of a chat product report markup in the replies, with tags that were clearly never meant for them. On the Claude API, check first whether the model is Claude Opus 5 and whether thinking is off, since that pairing can let `<thinking>` and similar internal tags into the answer text. The recommended way out trades the off switch for a lower effort level, with thinking in adaptive mode:

```json
"thinking": {"type": "adaptive"},
"output_config": {"effort": "low"}
```